**Still on claude-sonnet-4-6. Must we upgrade for citations?**

*I assumed a feature like citations needs one of the newest Claude models. Our stack is pinned to `claude-sonnet-4-6` and `claude-opus-4-7`.*

No upgrade is needed, as both models support it. The citations feature, which returns the document passages behind Claude's claims, works on all active Claude models. The supported list includes:

- `claude-fable-5-1` and `claude-fable-5`
- `claude-mythos-5-1`, `claude-mythos-5` and `claude-mythos-preview`
- `claude-opus-5-5`, `claude-opus-5`, `claude-opus-4-8`, `claude-opus-4-7` and `claude-opus-4-6`
- `claude-sonnet-5-5`, `claude-sonnet-5` and `claude-sonnet-4-6`

To use it on your pinned models, set `citations.enabled=true` on each document in the Messages API request.